**Keeping concurrent Claude Code sessions from sharing a status line cache**

Suppose two Claude Code sessions are open at once, each in a different repository, and both use a status line script that caches git information in a temp file. If they shared one file, each could read the git state that the other had stored. A name that changed on each run of the script would fail differently, since the cache would be defeated. What the script needs is a cache filename that is unique across sessions yet stable across status line invocations inside a single session.